Picking Claude Haiku 4.5, Claude Haiku 5.5, Claude Sonnet 5, Claude Sonnet 5.5, Claude Opus 4.7, Claude Opus 4.8, Claude Opus 5, Claude Opus 5.5, Claude Fable 5, or Claude Fable 5.1 in Claude in Amazon Bedrock leaves open the option of dynamic routing across all available regions at no pricing premium. These are the models for which the global endpoint is available.